**What wording gets Claude Opus 4.8 to list everything it notices in a code review?**

Anthropic recommends this prompt language when coverage is the goal:

```text
Report every issue you find, including ones you are uncertain about or consider low-severity. Do not filter for importance or confidence at this stage - a separate verification step will do that.
```

The first sentence explicitly asks for uncertain and minor findings. The second tells the model that deciding what matters belongs to a later step. This wording counters a behavior of Claude Opus 4.8: when a review prompt asks it to be conservative or to report only high-severity issues, it might find bugs and then leave them unreported because they sit below the stated threshold.